**When to pin an MCP extension to a tag or commit**

Pinning to a tag or commit is what implementers SHOULD do when building on a Model Context Protocol (MCP) extension prototype, because assuming that one revision works with another is ruled out. Its Extension Maintainers may land breaking changes with no announcement, no deprecation and no review by the Core Maintainers. The Core Maintainers, for their part, may archive it or its `experimental-ext-<name>` repository whenever they choose. These conditions describe the Experimental stage in SEP-3392, created 2026-09-25.